# How to show a RAG answer together with its sources (Claude and MongoDB, Python)

The Claude Cookbook tutorial "How to build a RAG system using Claude and MongoDB" (published March 6, 2024) builds a chatbot over a collection of tech news articles. RAG, or retrieval-augmented generation, means fetching relevant documents first and passing them to the model as context. These steps cover the tutorial's final stage and assume that the Python function `handle_user_query` and the MongoDB `collection` already exist.

**1. Write the query as a plain string and make one call.** `handle_user_query(query, collection)` runs the vector search and then sends the question and the retrieved context to `claude-opus-5-5` through the `anthropic` library. No separate retrieval call is needed.

**2. Unpack both return values.** The function ends with this line:

```python
return response_text, search_result
```

The first value is the answer text from Claude. The second is the string compiled from the search results, which lets you display what the answer was based on.

**3. Print the answer, then the sources.**

```python
query = "Give me the best tech stock to invest in and tell me why"
response, source_information = handle_user_query(query, collection)
print(f"Response: {response}")
print(f"\\nSource Information: \\n{source_information}")
```

The backslashes in the last line are doubled, so the tutorial's output shows a literal `\n` after the "Source Information:" label.

**4. Read the source entries.** Every retrieved article gets its own line with six labeled fields: Title, Company Name, Company URL, Date Published, Article URL and Description. One entry in the sample output begins `Title: 3 Tech Stocks I Love Right Now, Company Name: 10Clouds`, and its Article URL points to the original story.